**Can I rebuild old and new tag values from the Activity Feed?**

*I'd like a before-and-after table of cost codes on remote sessions.*

Not from the activity alone. The Claude Enterprise Compliance API Activity Feed records `ccr_session_tags_updated` when a remote session's tags change, but it lists only the IDs of the changed tag keys. Key text and values never appear. Treat it as a signal, then read `session.tags` in the transcript response for the current values.

Two cases produce no such activity. Moving a session into or out of a project doesn't record it. And when a chat continues in a session, a tag change on that session is recorded as `claude_chat_tags_updated` instead, so watch for both names.